Matching dates are the quickest way to pair an older desktop-control tool with its header. A tool type ending in `20250124` takes `computer-use-2025-01-24`, and one ending in `20251124` takes `computer-use-2025-11-24`, sent on every request rather than just the first. Any bash or text editor tool included beside it has no such requirement. These types are `computer_20250124` and `computer_20251124`, the two earlier beta versions of Claude's computer use tool that exist besides the `computer_toolset_20260801` toolset.

```
anthropic-beta: computer-use-2025-01-24
```